A hospitality startup's operations lead, Wen, is building a form that lets colleagues set up new assistants, and she needs to know which boxes are mandatory and how long the text can be. The form submits to Create Agent (`POST /v1/agents`), the beta Managed Agents endpoint of the Claude API, which needs `managed-agents-2026-04-01` in the `anthropic-beta` header.

Two body fields are required: `model`, the model that powers the agent, and `name`, a human-readable label of 1 to 256 characters. An empty name falls below the minimum. The `description` field, which says what the agent does, is optional and holds at most 2048 characters.

```json
{
  "model": "claude-opus-5-5",
  "name": "Booking helper",
  "description": "Drafts replies to guest booking questions."
}
```

Wen marks the first two boxes as required and caps the inputs at 256 and 2048 characters.